A file uploaded to Claude Platform can be given a lifetime anywhere from 1 hour to 90 days, written in whole seconds as 3,600 through 7,776,000. The clock starts at upload, and the choice is final for that file: it can be neither extended nor shortened afterward. Decide on the duration before uploading and pass it in the Files API parameter `expires_in_seconds`.